Knowing how an expert witness handles certain types of questions, or whether a witness's past testimony has been inconsistent, is information that attorneys often seek in previous transcripts. These two examples of transcript review come from Anthropic's case study on Steno, a company whose court reporting and remote deposition services involve proceedings that are captured in transcripts.